Searching is only half of what the Claude Platform web search tool does; citing the results is the other half. It is a server tool, so the Claude API runs it internally and the developer does not handle execution. A request lists it among its tools with an entry like this one, which uses the basic version:

```json
{"type": "web_search_20250305", "name": "web_search", "max_uses": 10}
```

With that entry in place, Claude can search the web and cite the results.